**Lab exercise: break the prefix check on purpose**

This exercise uses Claude Fable 5.2 on the Claude API, and Claude Mythos 5.2 follows the same rules. The prefix check compares everything before a thinking block, a block holding the model's reasoning, with what preceded it when it was generated. "Everything" means the `system` prompt, the `tools` and each earlier message.

**Step 1: baseline.** Ask a hard scheduling question and get an assistant turn that contains a thinking block. Append that turn untouched, every block in its returned order, then append a follow-up. Leave `system` and `tools` alone. The check passes.

**Step 2: edit.** Resend the follow-up after rewording the first user message. The thinking block now follows altered content, and the API answers with a 400 error, a breaking change from Claude Fable 5.1.

**Step 3: drop.** Repeat step 2 with the `thinking-binding-controls-2026-08-01` beta header and this fragment:

```json
"thinking": {"block_binding": {"prefix_mismatch_behavior": "drop_block"}}
```

The request proceeds without the invalidated block.

**Step 4: inspect.** Find the top-level `input_transformations` array in the response, which lists each dropped block. Java and PHP name the field `inputTransformations`, while C# and Go use `InputTransformations`. Under the same header, the array also reports blocks dropped because a model can't read them after a model switch.

**Discussion.** Step 3 is a temporary measure, as dropping blocks can raise output tokens. Production code should follow step 1: constant `system` and `tools`, assistant turns returned verbatim, and a `messages` list that receives additions only, with nothing earlier changed, reordered or removed.